# Reference card: read `actor.type` first on Compliance API activities

Activities in the Claude Compliance API Activity Feed describe who acted through `actor` fields. `actor.type` is the discriminator: it tells you which other fields to expect. Check it before joining an activity to events in a security information and event management (SIEM) system such as Splunk, Datadog, Microsoft Sentinel or Cribl.

**When `actor.type` is `user_actor`**

- `actor.user_id` and `actor.email_address` are present.
- Make `actor.user_id` the primary join key, matched to your identity provider's stable user identifier. It is opaque, identical across every Compliance API endpoint and activity payload, and untouched when the user's email or display name changes.
- Fall back to matching `actor.email_address` with directory email when no stable ID is available.

**When `actor.type` is `api_actor`**

- `actor.api_key_id` attributes the access to one Compliance Access Key or Admin API key.
- To audit who queried compliance data, request `activity_types[]=compliance_api_accessed` and read this field in your client.
- Coverage is partial. Most Compliance API calls emit such an activity, but some leave none even when they succeed, so an empty stretch is not evidence that no one looked.

**When `actor.type` is `anthropic_actor` or `scim_directory_sync_actor`**

- `actor.ip_address` and `actor.user_agent` are absent. These two types are examples; other actor types can lack the fields as well.

**Device, network and time joins**

| Field | Match it against |
| --- | --- |
| `actor.ip_address` (when present) | Network, VPN and endpoint logs |
| `actor.user_agent` (when present) | Endpoint and device inventory, and the client app that sent the request |
| `created_at` | Any source, by time window |